**Q: What can the two agents in the commerce-agents retail demo actually do?**

The retail example in anthropics/commerce-agents has two surfaces, each with its own agent. On the storefront, the shopper's side, the agent searches, compares products, plans, fills the cart and stages checkout, and it keeps its memory across restarts. On the merchant portal, the store operator's side, the agent shows the morning digest and stages three kinds of change: restocks, listing fixes and promotions. Those staged changes are applied from the preview card. Both agents work over the same ACME catalog.